During an on-call shift, Kwame needs a quick terminal check of where a federation rule is enabled in his Claude API organization, without writing a program. A single curl call to the List Federation Rule Workspaces endpoint does it:

```bash
curl https://api.anthropic.com/v1/organizations/federation_rules/$FEDERATION_RULE_ID/workspaces \
    -H 'anthropic-version: 2026-10-21' \
    -H "Authorization: Bearer $ANTHROPIC_API_KEY"
```

He sets `FEDERATION_RULE_ID` to the rule's ID. The second variable deserves care: despite the name `ANTHROPIC_API_KEY`, the bearer credential must be an OAuth access token with the `org:admin` scope, because Admin API keys are not accepted. Kwame can get such a token from `ant auth login --scope org:admin` or from a workload identity federation rule. The call returns all explicit per-workspace enablements in one response.